A marketing analytics bot saves every reply from Claude into its history. Occasionally, after a long campaign analysis is delivered, Claude asks to wait again and never reports the numbers. The history shows a blank reply just before the delivery.

This can happen with async tools on the Claude API, where a slow custom tool call is answered as running and its output follows as a late result. The response that ends Claude's turn can be empty, with no blocks in its `content`. The API accepts such a response in `messages` with the late result after it, but Claude might then call `wait`, the tool it uses to pause for results, and not report the result.

Add a check before storing responses, and leave an empty one out of `messages`. The ready result is then sent under the rules for results after a left-out response.